**Not validating inputs**

"Not validating inputs" is one of the common mistakes in Claude Code plugin commands named by the command-development skill of the plugin-dev plugin. Its examples call it risky to use `$1`, the first positional argument, without a check. The better form first tests the value in bash and deploys only if it is valid:

```markdown
# Risky - no validation
Deploy to $1 environment

# Better - with validation
Validate: !`echo "$1" | grep -E "^(dev|staging|prod)$" || echo "INVALID"`
Deploy to $1 environment (if valid)
```